Retrieving every agent in a Claude Managed Agents (beta) list, rather than one page of them, takes different code depending on the Anthropic SDK language. A Python or TypeScript program iterates directly over the result of `client.beta.agents.list` and keeps receiving items across pages. A Go program that iterates over the plain result of `client.Beta.Agents.List` sees a single page, and the same holds for the remaining SDKs, which all need a separate method. The feature behind both routes is SDK auto-pagination, a forward-only iterator driven by the `next_page` cursor.